The Beta Services section of Anthropic's Service Specific Terms applies to Resumable Messages because the feature, which resumes a paused turn on Claude, is in beta. It is provided under that section together with the customer's agreement with Anthropic, for example the Commercial Terms of Service. The texts are published at https://www.anthropic.com/legal/service-specific-terms and https://www.anthropic.com/legal/commercial-terms.